**How does the Claude API notice that I changed a setting halfway through a message thread?**

It compares each later request with a fingerprint. For a message thread (beta, header `message-threads-2026-08-12`), the API stores three things: the conversation that it sends to the model, the `system` and `tools` from your create request, and a fingerprint of the fixed fields, which are the request fields that must stay the same for the whole thread.

When a fixed field differs from the stored value, the request fails with status 400 and the code `thread_fingerprint_mismatch`. The error message names the fields that differ. Either send the original values again, or start a new thread if the change is intended, because an existing thread can't take a new value for a fixed field.